**Questions and Answers on the GNU GPL v3.0**

The anthropics/skills repository's third-party notices reproduce the GNU General Public License v3.0 for FFmpeg 7.0.2.

*Must I accept the License to run the Program?*
No. Section 9 requires no acceptance for receiving or running a copy, or for ancillary propagation occurring solely from using peer-to-peer transmission to receive one. Modifying or propagating a covered work does indicate acceptance, since only the License permits those acts and they otherwise infringe copyright.

*What does the 30-day period refer to?*
It belongs to section 8. A violator's license from a particular copyright holder is permanently reinstated when three conditions hold: the holder gives notice by reasonable means, it is the first notice of violation of the License (for any work) from that holder, and the cure comes prior to 30 days after receipt.

*Why does the License mention 28 March 2007?*
Section 11 bars conveying a covered work while party to an arrangement with a third-party software distributor in which you pay according to the extent of your conveying and the distributor grants your recipients a discriminatory patent license, tied to the conveyed copies or to specific products or compilations containing the work. The bar does not apply if the arrangement was entered into, or the patent license granted, prior to that date. "Discriminatory" describes a patent license that leaves out, prohibits or is conditioned on not exercising rights the License grants.

*May GPL and Affero code form one work?*
Yes. Section 13 allows a covered work to be linked or combined with a work under version 3 of the GNU Affero General Public License, and the result conveyed. The covered part stays under the GPL, while the network-interaction requirements of the Affero license's section 13 apply to the combination as such.